Sending the wrong PKCE verifier, or a redirect URI that differs from the one in your pushed authorization request, uses up a Linked billing (Claude Platform OAuth, beta) authorization code. The customer then needs to approve your app a second time. A code past its 5-minute lifetime, or one that was already exchanged, fails as well. The code exchange reports all four of these problems as `invalid_grant`.